An `AnthropicBedrock()` call without `aws_region=` needs review when upgrading the `anthropic` Python SDK to 1.x, because the Bedrock client now raises `ValueError` if no AWS region is configured. Check whether the deployment supplies one through env files, Dockerfiles, deployment manifests or AWS profile config. If it demonstrably does, the call stays as it is. Otherwise it needs `aws_region=` or the `AWS_REGION` environment variable. Hardcode `"us-east-1"` only when that old implicit default was the region actually in use:

```python
client = AnthropicBedrock(aws_region="us-east-1")
```